**Worked example: a shift calendar in Claude for Manufacturing onboarding**

A plant drops a shift calendar into Step 2, bulk document intake, of the Claude for Manufacturing `onboarding` skill. The skill routes shift calendars and HR documents to Step 4, where they supply the shift pattern and no more than a hint about the day boundary. Other data files go elsewhere. Tabular exports go to Step 3 for source identity, cadence, timezone hints and shift times. Asset registers go to Steps 3 and 7 for vocabulary and machine classes, and routing or cycle-time exports go to Step 7, where setup hours and cycle times by work center become candidate machining data.

Under the guardrail "mined is not confirmed", the start times are shown as inferred, with the file named, because a bare value reads as settled: "three shifts, 07:00 / 15:00 / 23:00 (inferred, from Fairview-shift-calendar-2026.txt)". At Step 4 the user is asked to confirm or correct them. The production-day boundary is asked directly in any case, since a calendar shows when shifts start but not which day the 23:00 shift's output belongs to.

If the user says the times are different, the file loses. Claude records the user's answer and states the contradiction once, naming the file, so that a stale document gets found. A related guardrail bars taking vocabulary or a capability from one document: two consistent sources are needed, or Claude asks.

Nothing from the calendar is acted on before the user's yes at Step 11, and the profile is written once, after approval. The setup summary gives each file one line covering what it was identified as, which step it fed and what it supplied, for example: "`Fairview shifts 2026.pdf` — shift calendar; supplied the three shift start times (confirmed)." An unidentified file is listed as unidentified.